**Q: Our account team confirmed the approval a minute ago, yet attaching the bucket still returns `grant_required`. Did they approve the wrong thing?**

Possibly nothing is wrong: a new approval can take a short while to reach the API, so send the request again. In the Admin API for Enterprise Frontier Safeguards (EFS, beta), a 400 with `error.details.error_code` set to `grant_required` means Anthropic's approval of customer-owned storage doesn't cover the workspace, and nothing changes. Approval can apply to your whole organization or only to chosen workspaces.

If the error keeps coming back, check that an Organization Admin has accepted the EFS and Enterprise Data Controls terms. After that, ask your Anthropic account team to have the workspace approved, and resend.